A publishing house built an internal form where staff edit how Claude replies in Slack channels. The developer wants a save to fail when a colleague has changed the same value since the form loaded, and she is looking for a version check to send along.

The Claude Tag API, in beta for Claude Enterprise organizations, has none: no request takes a precondition. When two callers change the same setting, or the same Bundle's instructions, one after the other, the last write wins and replaces any change made since that caller's read. If the other change lands while her request is still running, her request can return a `409` conflict error instead.

A `409` therefore can't be relied on to catch stale edits. Her form can reread the value just before saving to narrow the gap, route edits through one writer, and handle `409` as a possible outcome.